`session.outcome_evaluation_ended` is scoped to one iteration. In Claude Managed Agents webhooks (beta on the Claude API and Claude Platform on AWS), this session event signals that outcome evaluation for a single iteration has completed. Like other webhook events, it delivers the event `type` and `id` without the full object, so details come from a `GET` call.